**`max` effort and tool-result turns**

Even `max`, the top value of the Claude API's `effort` parameter, does not force thinking at each step of a tool-use loop, the cycle in which Claude calls tools and receives their results. Higher effort makes thinking more likely and longer in general. A follow-up request whose only job is processing tool results is an exception: Claude can skip thinking on it at any effort level, from lowest to highest.